A nurse at a community clinic suspects a patient had a bad reaction to a new prescription. She asks whether the research add-on on her Claude setup could look at the patient's chart, tell her what to do, and send the report to the regulator for her.

The Arca Life Sciences plugin (Arca FDA, Trials & PubMed in the Claude marketplace) does none of those three things. Its listing states that it has no access to private documents, patient data or non-public FDA correspondence. It cannot file reports or submissions, so any report has to go through another channel. What it returns is research material, not medical advice. Within those limits, it can search public records such as drug labels and adverse event data, citing the original sources, as background reading for her.